**Questions and answers: Claude Code skills and the Claude Academy course on them**

A skill is guidance, written in a SKILL.md file, that Claude Code reads automatically when a request matches. The questions below concern skills and the Claude Academy course "Introduction to agent skills".

*How long is the course?*
It runs about 1 hour and is divided into 6 lessons.

*Is there a badge at the end?*
No. Finishing "Introduction to agent skills" does not earn a completion badge.

*What does `allowed-tools` do?*
It is the skill setting for pre-approving tools. The course pairs it with a second authoring topic, how to write an effective skill description.

*My colleagues need the same skill. How can it reach them?*
Four routes exist for sharing Claude Code skills. A skill can travel in a project repository, in a plugin, through enterprise managed settings, or through a custom subagent. The course covers all four.

*Are skills the only option to consider for a use case in Claude Code?*
They are one of several. CLAUDE.md, subagents, hooks, and MCP servers are the alternatives that the course sets beside skills, and it teaches how to pick among the five for a given use case.

*Why do subagents come up twice?*
They appear in two roles. Subagents are one of the options weighed against skills for a use case, and custom subagents are also one of the ways to share skills.